**Applying multiple conditions to Claude Code hooks**

Someone who wants a Claude Code hook to cover both `git` commands and `rm` commands has two conditions to express, `"Bash(git *)"` and `"Bash(rm *)"`. The way to apply them is to define two hook handlers, one per condition. Chaining the rules with `&&` or `||`, or writing them as a list, isn't supported. The limit comes from the handler's `if` field, the filter written in permission rule syntax, which accepts a single rule and nothing more.